Halfway through a Claude Code session, Diego, a data engineer, looks back at his conversation. The first stretch is a sprawling exploration of an old pipeline. The recent stretch holds a careful design discussion. He wants to shrink one portion of the history and not the entire thing, so summarizing everything feels too blunt.

Claude Code can compact part of a conversation through `/rewind`. Diego runs the command, selects a message to serve as the dividing point, and picks one of two options:

- **Summarize from here**
- **Summarize up to here**

To condense the early exploration, he selects the message where the design talk begins and chooses **Summarize up to here**. This differs from `/compact`, which replaces the conversation with a structured summary.